A cloud architect at a logistics firm has two teams with separate Amazon Bedrock cost tags and one contractor who works for both. He wants a single configuration that keeps each team on its own bill, lets the contractor choose, and covers everyone else.

With Claude apps gateway on AWS, each team's model id points to a tagged Bedrock application inference profile, and `managed.policies` in `gateway.yaml` pins identity provider groups to those ids. Since the first matching policy applies by default, the pair's group goes first, the single teams next, and the catch-all last:

```yaml
managed:
  policies:
    - match: {groups: [team-platform-and-data]}
      cli: {availableModels: [platform-claude-opus-4-8, data-claude-opus-4-8], enforceAvailableModels: true}
    - match: {groups: [team-platform]}
      cli: {availableModels: [platform-claude-opus-4-8], enforceAvailableModels: true}
    - match: {groups: [team-data]}
      cli: {availableModels: [data-claude-opus-4-8], enforceAvailableModels: true}
    - match: {}
      cli: {availableModels: [claude-opus-4-8, claude-sonnet-4-6], enforceAvailableModels: true}
```

The `match: {}` entry matters: without it, a developer matching no policy gets every model in the catalog and can bill either team's profile.